Fatima's literature-review agent just received a summary of its long conversation from Claude. Her first instinct was to append it to the end of the message list, which would make the conversation longer rather than shorter.

With server-side compaction, a beta feature of the Claude API, the summary takes the place of the old messages. It arrives as a compaction block. Once `stop_reason` is `"compaction"`, she replaces everything in the history with two messages: an assistant message that contains the block, then the next user message. In Python, where `summary` is the response to the summary request:

```python
history = [
    {"role": "assistant", "content": summary.content},  # the block, as it came
    {"role": "user", "content": "Keep going with the task."},
]
```

The block must go back unchanged, and every later request needs the beta header `compact-2026-09-04`.